The List Skill Versions endpoint of the Claude API can be called with curl at the host `api.anthropic.com`. The command places the skill's ID in the path through `$SKILL_ID`, sends the header `anthropic-version: 2026-10-21`, and authenticates by passing `$ANTHROPIC_API_KEY` as a bearer token in the `Authorization` header.

```bash
curl https://api.anthropic.com/v1/skills/$SKILL_ID/versions \
    -H 'anthropic-version: 2026-10-21' \
    -H "Authorization: Bearer $ANTHROPIC_API_KEY"
```